**Planning worksheet: what to build yourself and what to hand off on the Claude API**

Several jobs around a Claude Messages API call can be written by hand or left to an SDK or platform feature. Each job is triggered by a `stop_reason`, the response field that states why Claude stopped generating. Answer these questions before writing loop code.

**1. Does the application call tools?**
A `tool_use` stop means Claude is calling a tool, and the application has to run it and return the result. For most use cases, hand this to the SDK tool runner. It executes the tools, repeats the `tool_use` cycle, formats results and handles retries, and it needs far less code than a manual loop.

**2. Are any of those tools async?**
If so, the answer to question 1 changes. The tool runner does not support async tools, and neither does the basic manual loop, which stops at the first response whose `stop_reason` is not `tool_use`. A tool call may still be running at that moment. Plan a dedicated async tool loop.

**3. Where should a refused request be retried?**
A `refusal` stop means Claude declined to respond. Read `stop_details`, then retry on a fallback model. That retry can run server-side, or it can live in your own client code.

**4. Do requests enable Resumable Messages (beta)?**
This feature lets one turn span several requests. When a response is cut off, its `content` excludes the incomplete block, so joining text from hand-written "please continue" requests can drop part of the answer. Use the feature's resume-a-turn procedure. Its steps also replace the standard handling of `max_tokens`, `tool_use`, `pause_turn`, `refusal` and `model_context_window_exceeded`, so settle this question first if the answer may be yes.